**Does Claude Code have to reach the network to load my plugins when it launches?**

No. At session start, Claude Code loads plugins from what is already on your machine: the install records in `installed_plugins.json` and the plugin files in the cache, both under `~/.claude/plugins/`. That step uses no network. Marketplace checks come later. Once the session has started, Claude Code examines the marketplaces your settings declare, working in the background. That background check is where it clones a declared marketplace missing from `known_marketplaces.json`, or re-fetches one whose source you changed in settings. A plugin missing from the cache can show up as `Plugin "<name>" not cached at <path>` in the **Errors** tab of `/plugin`.